Creating the hosted shopping agent from Anthropic's commerce-agents repository on Managed Agents takes two exported variables and one flag:

```bash
export ANTHROPIC_API_KEY=<API_KEY>
export STOREFRONT_MCP_URL=https://<YOUR_HOST>/mcp
scripts/deploy_managed_agent.sh shopping-agent/managed-agents/shopping-agent --live
```

This live run uploads five skills, creates the agent and prints its id. Without `--live` it is a dry run that only prints the `/v1/agents` request body, which is the default. The script responsible is `scripts/deploy_managed_agent.sh`, which relies on `commerce_common.manifest` to resolve the manifest before posting it.